The beta data controls API lives on the Claude API, and it is what sets keys and buckets for a project that uses Enterprise Frontier Safeguards (EFS) on Google Cloud's Agent Platform. Calls do not go to Agent Platform. A caller needs three things: a Claude Console organization that isn't managed through a cloud provider, proof of owning each project that sends requests or holds a key or bucket, and Anthropic's approval to set keys and buckets.